The arguments that Claude Code passed to an MCP (Model Context Protocol) tool are found in a telemetry payload named `tool_input`, provided that `OTEL_LOG_TOOL_DETAILS=1` is set. The same record identifies the call through `tool_name`, `mcp_server_scope`, and a second payload, `tool_parameters`, which holds `mcp_server_name` and `mcp_tool_name`. It covers MCP calls that ran and weren't interrupted. The OpenTelemetry event to query for all of this is `tool_result`.